**`read_only` original plus a fresh store in one session**

`read_only` access lets a Claude Managed Agents session keep an older memory store (beta) available without adding to it. The setting is useful when a store has grown past its useful scope. The session attaches that original store as `read_only` and also attaches a fresh store to receive new content. With both attached, the agent can read memories from either one, but its writes go only to the fresh store, so this session adds nothing further to the old one.